# Decision guide: which version of the Anthropic TypeScript Foundry SDK does a project need?

A team that pins the Anthropic Foundry SDK for TypeScript can find its minimum version by listing the features its code uses and taking the latest release among them.

- **The code uses client middleware.** Support for middleware arrived in version 0.3.0 on 2026-06-05, which makes 0.3.0 the floor.
- **The code targets `claude-sonnet-5-5`.** That model was added in version 0.5.0, released on 2026-09-28.
- **The code uses `execution_identity` on Managed Agents agents.** Version 0.6.0 added it on 2026-10-14.
- **The code works with message threads.** API support for them came in version 1.1.0 on 2026-10-22.
- **The tooling imports the package's `package.json`.** Version 1.2.0, dated 2026-12-09, added support for importing `package.json` from each package.

The first three needs can be met within the 0.x releases. The last two lie beyond version 1.0.0 (2026-10-21), whose support for the new API version `2026-10-21` was flagged as a breaking change, so a project on 0.x has to cross that release to reach them.

As an example, a service that calls `claude-sonnet-5-5` through a client with middleware needs at least version 0.5.0. If it later adopts `execution_identity` for its Managed Agents agents, the minimum rises to 0.6.0. Adding message threads would move it to 1.1.0.